**Q: `/brand-voice:generate-guidelines` with no arguments: where does it look?**

When you pass no sources, this command from Tribe AI's Brand Voice plugin for Claude Cowork gives Claude a numbered list of places to check:

1. A discovery report (the output of `/brand-voice:discover-brand`) generated in the current session.
2. The file `.claude/brand-voice.local.md`, for known locations of brand material.
3. Connected platforms that may hold existing materials: Notion, Confluence, Google Drive, Box, SharePoint and Gong.

Should all three come up empty, the command's fourth step is to suggest running `/brand-voice:discover-brand` first. The list applies only when no sources are specified. Any sources that you do name in the argument are the ones the command processes.